**Two of our five AWS accounts send requests to Claude Fable. Can I push all five through the same Amazon Bedrock ZDR checklist?**

Treat those two differently, at two points in the setup of zero data retention (ZDR) for end customers. The first point comes before you start. When you tell your Anthropic account team which AWS accounts you plan to use, say which ones serve Claude Fable, and don't opt those accounts in until the team has answered.

The second point is the step where an account's retention mode is set to `none`. That mode can block Claude Fable, so leave the mode alone on any account that serves it, and on any project that serves it. Contact your Anthropic account team about those accounts and projects instead.